A pinned Slack message at a freight-tracking company reads: "Please don't touch Claude's settings by hand." It is the platform team's home-made guard. Admins overlook it, make their edits, and complain when the next deployment wipes them out.

Claude Tag read-only mode does that job better than a reminder. It stops most manual edits to Claude Tag settings before they happen. Claude Tag's API, which manages Claude's settings in Slack, is in beta and available to Claude Enterprise organizations only.

The mode suits this team because its settings live in the `anthropic_beta_claude_tag_*` resources of Anthropic's Terraform provider. Without it, an edit goes through and the next `terraform apply` undoes most such changes. With it, admins propose changes in the Terraform configuration, where a plan can be reviewed before Claude's settings change in Slack. Read-only mode covers most manual edits, not all of them.